**Checking for an error when building a Go tool**

Tool construction in the Claude Go SDK returns an error next to the tool, so an `if err != nil` check belongs right after it. The call combines a tool name, a description and a handler function for use with the beta tool runner, which automates the cycle of tool calls and results. It is `toolrunner.NewBetaToolFromJSONSchema`, imported from `github.com/anthropics/anthropic-sdk-go/v2/toolrunner`.

```go
type SquareInput struct {
	N int `json:"n" jsonschema:"required,description=Number to square"`
}

square, err := toolrunner.NewBetaToolFromJSONSchema(
	"square",
	"Square a number.",
	func(ctx context.Context, input SquareInput) (anthropic.BetaToolResultBlockParamContentUnion, error) {
		return anthropic.BetaToolResultBlockParamContentUnion{
			OfText: &anthropic.BetaTextBlockParam{Text: fmt.Sprintf("%d", input.N*input.N)},
		}, nil
	},
)
if err != nil {
	log.Fatal(err)
}
```